**Q: I've run plenty of closings. What won't the claude-for-legal closing-checklist skill do for me?**

The skill, part of Anthropic's corporate-legal plugin, states three limits. First, it doesn't obtain consents, file forms or draft documents; it tracks that those things need to happen. A third-party consent appears as an item with a status, but someone on the deal still has to get it. Second, it doesn't decide what is blocking. The purchase agreement decides that, and the skill reads the agreement. Third, in its own words, "It doesn't close the deal. It tells you when you can."